**Before writing any code against the Claude Tag API, what exactly should I request so authentication works on the first try?**

Request an Enterprise Admin API key that is bound at the organization level, meaning that it belongs to the organization as a whole. Your primary owner can provide one. It needs the scope `read:claude_tag` for reads and `write:claude_tag` for changes. Send it in the `x-api-key` header, along with `anthropic-beta: experimental-claude-tag-2026-10-21`, because the API is a beta limited to Claude Enterprise organizations.

Two `403` codes tell you which part went wrong. `organization_level_scoped_api_key_required` means that you sent the wrong kind of key. `api_key_scope_missing` means that the key lacks the scope the endpoint requires, so switch to a key that has it. When the response includes a code, it appears in `error.details.error_code`.